Five facts are established from one quick read-through before detailed IP analysis begins in anthropics/claude-for-legal. They are the agreement type; the company's side on IP; the counterparty's name and sophistication, whether individual, startup or BigCo; any consideration for the IP itself, which may be salary, fee, royalty, upfront payment, equity or none; and governing law and venue, checked against the practice profile for an escalate/never flag. The ip-legal plugin's ip-clause-review skill places this work in its first step, Orient.